**Questions and Answers: How Claude Generates Text and When It Stops**

These answers describe what happens once a request reaches Claude through Google Cloud's Vertex AI.

*Does Claude write the whole reply in one pass?*
No. Generation is iterative. Claude selects a word, adds it to the sequence, and repeats the entire process to get the next word.

*How is each word chosen?*
Claude represents the text as embeddings, which are long lists of numbers standing for meaning, adjusted to fit their context. These pass through an output layer that gives every possible next word a probability.

*Is the most probable word always the one selected?*
It is not. Claude uses a mix of probability and randomness, so a word rated at 23% can be picked over one rated at 30%. The purpose is more natural, varied responses.

*What ends the loop?*
Claude runs three checks after each token, a token being a small chunk of text such as a word or symbol:

- Has the output hit the max tokens limit specified in the request?
- Was an end-of-sequence token generated, marking a natural ending?
- Has a predefined stop phrase, called a stop sequence, been encountered?

*Will users see the end-of-sequence token in the chat window?*
They will not. It is a special signal rather than visible text, and Claude uses it to indicate that it has come to a natural conclusion. After producing "Quantum mechanics is a form of computing.", for instance, Claude can emit that token and finish.